**Q: Our team keeps adding to CLAUDE.md, and it now holds our whole API style guide. More detail is better for Claude Code, right?**

Not in that file. CLAUDE.md loads at session start and is part of every request, so aim to keep it under 200 lines. Too much context can fill the window, and it can add noise that makes Claude lose track of your conventions.

Move reference material such as the style guide into a skill, a markdown file of knowledge or instructions whose full content loads on demand. CLAUDE.md can then simply say "follow our API conventions." For help deciding what to cut, run this in Claude Code:

```
/doctor
```

It gives you trim proposals for a checked-in CLAUDE.md.